**Q: I'm new to this. In the single-agent-loop-kit support-desk example, the returns subagent has a 30-day rule, so I assume the backend rejects late returns?**

It doesn't. According to the example's answer key in anthropics/single-agent-loop-kit, the hard limits on returns (30 days, final sale) exist only as prompt text, and `Backend.create_return` does not enforce them. That gap is part of the evidence planted for an audit to find.

The key gives the `returns` subagent the verdict `fold`. The subagent amounts to a four-step procedure plus a policy over three API calls, and it reads little. Its persona, "Remy, the cheerful Returns Concierge", also clashes with the brand voice of Tamberwick Home, the made-up company that the example is built around.